**How to find things in Claude's new Organization settings menu**

These directions cover the Organization settings menu that Anthropic announced in the Claude changelog on Dec 10, 2026. At that time the menu was rolling out on Team and Enterprise plans, so the steps apply once the new menu has reached an organization on one of those plans.

1. **To open Billing or Usage,** look in Spend. This is a new section, and both pages now sit inside it. The menu groups pages into collapsible sections, so expand a section if it is collapsed.
2. **To reach the page that used to be called History,** look for Billing history, which is its new name.
3. **To search,** go to the top of the page, where search is placed in the new layout.
4. **To check notifications,** use the notifications bell, which is also at the top of the page. If the organization is on Enterprise and has Home, keep using Home for notifications.
5. **To open personal settings,** use the profile menu.
6. **To find Back to app,** look at the bottom of the menu, where it has moved.

As an example, a person on a Team plan who wants to view Usage and then return to Claude opens the Spend section, selects Usage, and afterwards chooses Back to app at the bottom of the menu.